A chief operating officer at a credit fund maps one routine task and finds that it passes among several colleagues, then over to another department, before it is finished. She asks what bringing in an AI agent would do to all that passing back and forth. Anthropic's guide "The AI investment firm" says that handoffs between people become simpler, and it gives the reason: an agent can take a task through several steps. The guide applies this both to handoffs within a team and to handoffs between teams. The point appears under the practice "redesign roles for human-agent work," in which leading firms expand existing roles, add new ones such as agent operators, and rethink how junior staff learn the job.